**`inferenceGatewayAutoModeServerChecks` in Claude Desktop**

`inferenceGatewayAutoModeServerChecks` is a boolean managed configuration key for Claude Desktop, labeled "Server-side Auto mode checks". It first shipped in v4.16336.0, released on 2026-11-03. That spelling is the MDM key name, used when settings are deployed through a plist or the registry. Administrators who use a local configuration file or bootstrap remote configuration write the same setting as JSON, where it has the shorter name `autoModeServerChecks` and sits inside the `inference` object:

```json
{
  "inference": {
    "autoModeServerChecks": "<boolean>"
  }
}
```